Absent, empty, or holding unfamiliar keys: a verdict service has to accept all of these for one part of the body that Anthropic sends before inference. That part is set aside for extensions, pairs string keys with string values, and currently comes through empty, so no allow or deny decision should require anything from it. Its name is `metadata`, a field of the prompt frame in Inference hooks, which only Claude Enterprise organizations can use.